**Comparing the three tool groups in the Loopio plugin for Claude**

The Loopio plugin connects Claude to Loopio, a platform for responding to RFPs (requests for proposal) and proposals. Its Claude Marketplace listing names twelve tools. Going by their names, they fall into three groups according to what they act on: the content Library, projects, and answer generation.

| Group | Count | Tools |
|---|---|---|
| Content Library | 3 | `search_library_entries`, `create_library_entry`, `update_library_entry` |
| Projects and project entries | 5 | `list_projects`, `create_project`, `list_project_entries`, `create_project_entry`, `update_project_entry` |
| Answer generation | 4 | `start_generate_answer`, `get_generate_answer_status`, `get_generate_answer_result`, `list_generate_answer_sources` |

The Library group is the smallest, and it is the only one with a tool whose name begins with "search." It pairs that search tool with one tool for creating an entry and one for updating an entry.

The project group is the largest and works at two levels. Two tools concern projects themselves (`list_projects` and `create_project`), while three concern the entries in projects (`list_project_entries`, `create_project_entry` and `update_project_entry`). Both the Library group and the project group therefore include a create tool and an update tool for their own kind of entry.

Answer generation has a different shape. None of its tool names begins with "create" or "update"; instead there is one tool to start generation, one for its status, one for its result, and one to list sources.